Two engineers share the repository for a warehouse inventory assistant built on the Claude API. One wants ideas for speeding it up with her files untouched. The other wants the edits made.

`/claude-api latency-optimize` serves both, and the wording of the request decides which behavior applies. A bare subcommand or a question gets a description of the changes and no edits. A request for changes, in any words, counts as permission to edit the working tree:

```
/claude-api latency-optimize make it faster
```

Those edits are left uncommitted and made one change at a time or as separate patches, so each can be reverted alone.

One kind of change is held back even then. Anything that costs money is proposed with its price and stays out of the code until the user has chosen a cost limit that covers it.